Code that reads `has_more`, `first_id`, and `last_id` from a Claude Files API file list depends on the beta response shape, `{ data, has_more, first_id, last_id }`, along with its `before_id` and `after_id` cursors. The current shape is `{ data, next_page }`: you return `next_page` as `page`, or request up to 100 files by `ids[]`, and the two old cursors trigger a 400 error. What selects the beta format is the presence of the `files-api-2025-04-14` header.